Permission policy support in Claude Managed Agents (beta), which controls the tool calls an agent can run, includes fourteen models outside the 4-series. Opus contributes `claude-opus-5-6`, `claude-opus-5-5`, and `claude-opus-5`. Sonnet contributes `claude-sonnet-5-6`, `claude-sonnet-5-5`, and `claude-sonnet-5`. Haiku has `claude-haiku-5-5`. Fable has `claude-fable-5-2`, `claude-fable-5-1`, and `claude-fable-5`. Mythos has `claude-mythos-5-2`, `claude-mythos-5-1`, `claude-mythos-5`, and `claude-mythos-preview`. Six 4-series models are supported in addition.